`traces.max_content_bytes` sets the most bytes of content that a single exported span can hold on a Claude API telemetry destination (an organization's OpenTelemetry endpoint). Valid numbers run from 1 to the API's maximum. A value of `null` sets no bound of your own, leaving only the API's maximum in force, and omitting the field on create does the same. If you send a number above the maximum, the error tells you what the maximum is.

```json
{ "traces": { "max_content_bytes": 1000 } }
```